# Design note: choosing an access mode for shared memory stores

**Context.** A team runs Claude Managed Agents (beta) in self-hosted sandboxes, one sandbox per session. Each session attaches two memory stores: a style reference that people maintain, and a notes store that agents update. The team's worker downloads both and syncs them.

**Style reference: `access: "read_only"`.** The worker uploads nothing from this directory, so no session can alter what the store holds. The team also wants each agent to keep reading accurate text for the whole session. The mode alone doesn't guarantee that, since `bash` and sandbox-served custom tools or MCP servers can still modify local files. The agent is therefore configured with `bash` disabled and without any custom tool or MCP server that writes to the sandbox's filesystem.

**Notes: `access: "read_write"`.** Several writers make conflicts possible. The term means a memory that changed in the sandbox and also in the store since the previous sync, where a deletion on either side is treated as a change. The worker resolves each conflict at its next sync.

**Consequence for cleanup.** Deleting a note from the store isn't final while a running session holds an unsynced edit to the same file. With the memory deleted in the store and changed in the sandbox, the worker creates it again from the file, reversing the deletion. The team schedules removals for times when no session is editing those notes and checks afterward that they stayed removed.

**Consequence for agent edits.** When both sides edit one memory, the store's version replaces the sandbox file.